Microsomal stability, efflux, CYP inhibition, brain penetration, and hERG inhibition are among the assays covered by a model suite described as spanning all tiers of ADMET (absorption, distribution, metabolism, excretion, and toxicity). To advance predictive performance, the models are fine-tuned to each customer's chemical space. These are Inductive Bio's claims about its full suite, made in its Claude marketplace listing, and getting that suite requires reaching out to the company.